**Allowing two organizations, or pre-selecting one, at Claude Code login**

Out of the box, Claude Code lets an account from any organization log in. A company with two Anthropic organizations can accept both by placing an array of UUIDs in `managed-settings.json`; with the array below, no organization is chosen in advance.

```json
{
  "forceLoginOrgUUID": ["xxxxxxxx-xxxx-xxxx-xxxx-xxxxxxxxxxxx", "yyyyyyyy-yyyy-yyyy-yyyy-yyyyyyyyyyyy"]
}
```

To have one organization already selected in a claude.ai or Claude Console login, give a single UUID as a string instead, which works from any settings file. Both forms are values of `forceLoginOrgUUID`.